**Finding the model ID, effort and speed of an archived agent**

The model ID of a Managed Agents agent is not a top-level string in the Claude API's example archive response. The value `claude-opus-5-5` sits under `id` inside an object that also has `effort` set to `{"type": "low"}`, `speed` set to `standard`, and an `inference_geo` field. That object is the `model` field of the agent returned by the beta Archive Agent endpoint. The identity value `{"type": "service_account"}` appears separately, in the field `execution_identity`.